A block of type `redacted` has exactly one field:

```json
{"type": "redacted"}
```

Claude Managed Agents (beta) can place it in the message content of agent events, where it holds the place of content withheld by Anthropic model policy. Only content that the platform emits contains these blocks. Including one in a user event makes the API reject that event with a 400 error.